**Finding a member's tagged requests**

To see how many of a member's requests to Claude models ran under a tag in any product, keep the date range within 31 days, leave rows ungrouped, and avoid `rbac_group_id` and `project_id` filters. Breaking any of these yields null, as does an organization without tags or counts that can't be read. Project requests qualify through the project's tag, and others through the tag on their chat or session. Recent days may still rise. Claude Enterprise organizations read this value as `claude_apps_tagged_request_count` from `GET /v1/organizations/analytics/users`, using a `read:analytics` key.